**Our Claude API spend is too high. Surely the first move is dropping to a cheaper model?**

Try lower effort on your current model first, provided that model exposes an effort parameter. Effort, set through `output_config.effort`, scales how much thinking and tool-call depth goes into a request while the model itself stays the same.

The method is an effort sweep: run the same sample of requests at each effort level and compare pass rate with cost per completed task. If a lower level handles your workload, you get the saving without a model switch. Confirm that your model supports effort before planning the sweep, and consider changing models only after you have the results.